**Seeing a member's cap and usage alongside the refusal**

Owen maintains an internal approval bot at a marketing agency. When the bot declines a request for a higher spending cap, he wants its log entry to include the person's limit and how much of it has been used.

The response from Deny Spend Limit Increase Request, part of the Claude API's beta organization API, can already carry that data. The returned `BetaSpendLimitIncreaseRequest` has a `spend_summary` field holding a `BetaSpendSummary`, which is the per-member effective-limit report row from `GET /spend_limits/effective`. The row contains `actor`, `amount`, `auto_raise`, `currency`, `period`, `period_to_date_spend`, `scope`, `source` and `spend_limit_id`.

For the log, Owen reads `amount` for the effective limit, `period_to_date_spend` for usage so far and `currency` for the unit. The whole `spend_summary` field may be null, so his bot checks it before reading anything inside.